Darnell is building a training tool for a logistics company with the Claude API. It has to pick a safety topic, outline a lesson on that topic and write a quiz about the lesson. His first idea was to fire off all three requests at the same moment, but the quiz cannot be written until the lesson exists, and the lesson needs a topic first.

Subtasks like these are non-parallelizable: they cannot run side by side, because each one builds on an earlier result. A chaining workflow is the pattern for this case. It splits a large task into smaller subtasks and runs them in sequence. Darnell sends the topic request to Claude, places the chosen topic in the outline request, and then places the outline in the quiz request.